Every night, an engineering firm's script asks Claude Opus 4.5 to review long bridge-load calculations, allowing 50,000 tokens for reasoning. Calls time out, and the developer has wrapped them in a retry loop.

Batch processing on Claude Platform is the better answer. The script uses extended thinking, the deprecated setting for earlier models in which `thinking.type: "enabled"` is paired with `budget_tokens`. When that budget exceeds 32,000 tokens, requests should go through batch processing to avoid timeouts, and 50,000 is well past the line.

The developer submits the nightly reviews that way, keeping `max_tokens` above the budget as the setting requires. It is also worth reading `usage.output_tokens_details.thinking_tokens` to learn how much thinking the reviews really use, since bigger budgets add latency and bring diminishing returns.